**What IDs do I need to delete a session resource in Claude Managed Agents? I assumed the resource ID alone would be enough.**

You need two. The Claude API's beta Delete Session Resource endpoint has two path parameters, both strings: `session_id`, which identifies the Managed Agents session, and `resource_id`, which identifies the resource inside that session. They both go in the URL:

```
DELETE /v1/sessions/{session_id}/resources/{resource_id}
```

With shell variables, the full address on the Claude API becomes `https://api.anthropic.com/v1/sessions/$SESSION_ID/resources/$RESOURCE_ID`. If your code keeps track of resource IDs for later cleanup, have it keep the matching session ID too, because the path can't be built without both values.